A kiosk in a library has shown its sign-in code, and its programmer wonders how the machine learns that the patron approved Zoom access. In Zoom's device flow, used on devices without browsers, the app finds out by asking repeatedly. The zoom-oauth skill in the partner-built Zoom plugin (anthropics/knowledge-work-plugins) shows the polling request:

```bash
POST https://zoom.us/oauth/token?grant_type=urn:ietf:params:oauth:grant-type:device_code&device_code={DEVICE_CODE}

Headers:
Authorization: Basic {Base64(ClientID:ClientSecret)}
```

The `device_code` and the polling `interval` of 5 seconds both come from the earlier device code response. The kiosk repeats the call at that interval, with its Base64-encoded client credentials, until the user authorizes. Zoom then returns an `access_token` and a `refresh_token`, and the app stores the tokens and stops polling.